**Two million product reviews to label with Claude Haiku 5.5, and finance wants the number lower. What lever do I have?**

Send the requests through the Batch API. For Claude Haiku 5.5, batch requests get a 50% discount, and it applies to input tokens and output tokens alike.

Review labeling usually means short prompts, which fall in the tier for prompts up to 100,000 tokens. The standard prices there are $0.10 per million input tokens and $0.50 per million output tokens, so half price comes to $0.05 and $0.25. A job that would total $200 in input and output charges at standard rates totals $100 when the same Claude Haiku 5.5 requests run in batches.